**Ruling out settings when `AGENTS.md` doesn't load in Claude Code**

Two setting values need to be ruled out when Claude Code fails to pick up a repository's `AGENTS.md` instructions: `claude-md` and `managed-only`. Both belong to **Project instructions**, and you can inspect its current value from a terminal session by opening the settings panel:

```text
/config
```

You might find no such setting in the panel at all. In that case you are in a session that is unable to load `AGENTS.md`.